When the environment variable for the Zoom token has not been set, or has been left empty, calls to the Zoom MCP server can fail. The remedy in the Zoom plugin's zoom-mcp runbook is to export the variable and restart Claude Code afterwards:

```bash
export ZOOM_MCP_ACCESS_TOKEN="your_zoom_user_oauth_access_token"
```

A missing or empty variable is what the runbook considers the likely explanation for the message `-32001 Access token is required`.